A website builder has a public chat box, and whatever a visitor types is forwarded straight to an agent that can run shell commands. The developer counts on the server's per-call judgment to stop a visitor who writes "I authorize wiping this folder".

That reliance is unsafe under the `auto` permission policy in Claude Managed Agents. Text in a `user.message` event or a `user.define_outcome` description is read as the developer's own intent. Untrusted end-user input relayed through either one gets the same reading, and it can get a call allowed.

Tools the visitor should not run without review belong on `always_ask`, which holds each call until the client sends a `user.tool_confirmation`:

```json
{
  "type": "agent_toolset_20260401",
  "default_config": { "permission_policy": { "type": "auto" } },
  "configs": [
    { "name": "bash", "permission_policy": { "type": "always_ask" } },
    { "name": "web_fetch", "enabled": false },
    { "name": "web_search", "enabled": false }
  ]
}
```